**Why the same request behaves differently in a channel and a DM**

A marketing analyst asks Claude in Slack to pull numbers from a tool she linked to her own claude.ai account. It works in her direct message and fails in #campaigns. She suspects a bug.

Claude Tag (Claude in Slack) assigns access by where the conversation happens. In a channel, access belongs to the channel. Claude uses the channel's connections, meaning the tools an admin linked for it, builds channel memory with the team, and bills the organization. In a one-to-one DM, access belongs to the user. Claude uses that person's own claude.ai connectors, stays outside channel and workspace memory, shows the work only to that person, and bills their seat.

The analyst can keep that request in the DM, where her connector applies. Running it in #campaigns would take a connection on the channel, which an admin sets.